# Worked example: clearing the waiting sessions in Claude Code agent view

Priya returns to a dozen background sessions and runs `claude agents` to open agent view, the research-preview screen that lists them as rows.

She starts with whatever needs her. Typing `s:blocked` in the input narrows the list to everything waiting on her. Several of those rows run her custom `reviewer` agent, so she adds a second filter after a space:

```
s:blocked a:reviewer
```

Only sessions matching both remain. A group she had collapsed has opened to show its matches, and one match is already selected, so `Enter` attaches to the full conversation. She answers and detaches.

Next she tries `s:ready` for the `Ready for review` group and `s:working` for sessions in progress. Clearing the input removes the filter, and the collapsed group folds again.

With the whole list visible, `Space` opens the peek panel on a selected row and closes it again. `→` attaches just as `Enter` does, and `Alt+1` through `Alt+9` attach to session 1–9 in the focused session's directory.

Then she tidies up. `Ctrl+S` switches grouping from state to directory. She pins her release session with `Ctrl+T`, renames a vague row with `Ctrl+R`, and moves another with `Shift+↑`. For an abandoned experiment she presses `Ctrl+X` to stop it, then `Ctrl+X` again within two seconds to delete it.

Her last task is new, and she wants to start it and watch it at once. She presses `?` to see the shortcuts in context. The overlay lists `ctrl+enter to start and open`, so in her terminal `Ctrl+Enter` dispatches and attaches immediately. The shortcut applies only in terminals whose overlay shows that line.